Claude's Pro and Max plans add steps before an account can be deleted. First, cancel the subscription from Billing settings. Second, wait until the current subscription period ends. Third, once the subscription has lapsed, delete the account on the web at claude.ai or in Claude for iOS or Claude for Android. The deletion is permanent and the account can't be recovered.